Turning off a single tool, say web search, does not mean dropping the whole agent toolset in the Claude Managed Agents beta. A per-tool config such as `{"name": "web_search", "enabled": false}` disables it, and `web_fetch` is disabled the same way. These configs sit in `configs`, beside a default permission policy, on the CreateAgent `tools` entry whose type is `agent_toolset_20260401`.

```json
{
  "tools": [{
    "type": "agent_toolset_20260401",
    "default_config": { "permission_policy": { "type": "auto" } },
    "configs": [{ "name": "web_search", "enabled": false }]
  }]
}
```